**My nightly axt-verify job ended with status 3. Is that an incident, and did I lose the progress it made?**

Status `3` says the check of your Access Transparency transparency log (beta) could not finish, and the response is to run it again. With the `run` command, everything verified so far is saved to the state file.

Possible causes are network errors, rate limiting or server errors that persisted past the retries, an unexpected response, or a failed write to the state file or the `--save` file. With `events FILE`, it also occurs when no published checkpoint covered an event's index during the wait. An event reported as uncovered on two runs at least a day apart counts as a verification failure. If a run has succeeded before and status `3` keeps recurring, escalate it.